Someone who wants every task to open with their systems already linked and their team's way of working already loaded can get there by customizing Claude Cowork one time. The work moves through three stages: giving Claude context and tools, capturing a process, and then bundling and sharing the result. Connectors and Instructions handle the first stage, Skills handle the second, and plugins handle the third. The setup carries forward into the full tasks that Cowork performs across files and tools.